deepline-analytics is the skill in the Deepline plugin, listed in the Claude marketplace, for answering analytics questions with Deepline. Its scope covers business analytics, RevOps (revenue operations), GTM (go-to-market) metrics, pipeline, revenue, funnel, customer and warehouse questions. It triggers on phrases such as 'query Snowflake'.